Component View, the embeddable option of the Zoom Meeting SDK for Web, has a five-step minimal architecture in the Zoom plugin's `zoom-meeting-sdk-web` skill. The browser page obtains a signature from the backend, creates a client, initializes it, joins the meeting, and then applies layout, style and customize options around the meeting's container.

```text
Browser page
  -> fetch Meeting SDK signature from backend
  -> ZoomMtgEmbedded.createClient()
  -> client.init({ zoomAppRoot })
  -> client.join({ signature, sdkKey, meetingNumber, userName, password })
  -> apply layout/style/customize options around the embedded meeting container
```